# How to Add a Handle to a Python MCP Server

A handle is an ID that an MCP (Model Context Protocol) server returns when a tool creates a record and that Claude sends back in later calls. These steps add one, named `event_id`, to a room booking server written in Python.

**1. Return a handle from the tool that creates the record.** Generate a unique ID, save the new event under it, and return the ID to Claude.

**2. Accept the handle in every tool that reads or changes the record.** Add it as an input and use it to find the event.

```python
import uuid

events = {}

@mcp.tool()
def create_event(name: str) -> dict:
    """Start planning an event. Returns an event_id."""
    event_id = str(uuid.uuid4())
    events[event_id] = {"name": name, "rooms": []}
    return {"event_id": event_id}

@mcp.tool()
def add_room(event_id: str, room_id: int) -> str:
    """Book a room for an event. Needs the event_id from create_event."""
    events[event_id]["rooms"].append(room_id)
    return f"Booked room {room_id}."
```

This is the simplest version. It holds events in the in-memory `events` dictionary, which a hosted server should replace with a shared database.

**3. Name the handle in the descriptions.** The triple-quoted text in each function is that tool's description. Here the two descriptions tell Claude that `create_event` returns the `event_id` and that `add_room` takes it as an input.

**4. Plan for new conversations.** A result such as `{"event_id": "7106843b-7d69-4e36-a6c6-1a29a8ff2e0b"}` stays in the conversation where it was returned, and Claude reads it from there when calling `add_room`. When the person starts a new conversation, Claude no longer has the ID, although the event is still saved on the server. Add a tool that lists the signed-in person's events and their IDs, so that Claude can find the right `event_id` again.